**A study drug from arrival to destruction: Section 6.3 in order**

The clinical-trial-protocol skill in Anthropic's anthropics/healthcare repository gives Claude a 100-line target for protocol Section 6.3, "Preparation/Handling/Storage/Accountability". Its six topics are acquisition, storage requirements, preparation instructions, handling precautions, dispensing and accountability, and expiration and stability. Much of that content follows the product through time.

**Arrival.** The draft says whether the product comes from the sponsor, a commercial supplier or pharmacy procurement. It describes temperature-controlled or special shipping and how the pharmacy verifies receipt.

**Storage.** A temperature range is specified, with 2-8°C, room temperature 20-25°C and frozen -20°C offered as examples. Light protection, humidity, storage location, shelf life, beyond-use dating after reconstitution and supporting stability data follow, along with procedures for temperature excursions, meaning breaches of the storage conditions.

**Preparation.** Where reconstitution applies, the draft gives diluent type and volume, mixing, final concentration and stability. Where dilution applies, it gives final volume, compatible diluents such as 0.9% NaCl or D5W, and incompatibilities. It covers special handling and personal protective equipment, names the preparation area (biological safety cabinet, sterile compounding area), sets rejection criteria such as particulates or discoloration, lists required label elements, and states whether prepared product is used immediately or within a stated number of hours.

**Dispensing.** Expiration is checked first. Pharmacy verification includes double-checks, accountability logs carry the subject ID, and the record shows date dispensed, quantity, lot number and expiration date.

**Close-out.** Procedures cover return and reconciliation of unused product, destruction of unused or expired product, and an audit trail for regulatory inspection.

The resulting protocol is preliminary and carries no FDA or IRB approval.